**Q: We turned off Code in Claude Desktop on 3P last week, so I figure the old coding conversations are gone from people's laptops. Right?**

No, turning Code off didn't remove them. In Claude Desktop on third-party (3P), setting `isClaudeCodeForDesktopEnabled` to `false` stops users from opening Code, the embedded Claude Code interface, but it deletes neither Code sessions nor their conversations on users' devices.

Cleanup comes from a different key, `codeSessionRetentionDays`. If you set it, the app deletes Code sessions and their conversations after a period without activity, and that deletion still happens while Code is turned off. Check whether your configuration includes that key if you expect the old sessions to be cleared.